**Q: Besides merging Cowork and chat, did Anthropic ship any new tools for making documents or decks that day? And who could use them?**

Yes. On September 16, 2026, the day it announced that Claude Cowork and chat were merging, Anthropic launched Claude Docs, for writing documents with Claude, and Claude Slides, for presentations that Claude drafts. It also made Claude Design, the product it had built for visual work, function inside Claude conversations. Docs and Slides were new, while Design already existed and gained a new place to work. At launch all three were in beta on paid plans, and Enterprise admins chose when to turn them on for their organizations.